**Q: As a reviewer on anthropic-sdk-ruby, I gather I should skip things like `downcase` on header names and hidden structs. Have I got that right, and is there anything similar?**

You have. REVIEW.md, the code review instructions for the Anthropic SDK for Ruby, lists both under "Don't report these" among the repository's own rules:

- `String#downcase` on a header name should not be reported as sensitive to the locale.
- A `Data.define` or `Struct.new` should not be reported when `private_constant` or an `Internal` namespace hides it from users.

The file's general "Don't report these" list adds another item: what an application can do to its own process, credentials or telemetry is not to be reported.